How does a property-management assistant show Claude a maintenance log that tenants and contractors can all write to? The landlord wouldn't expect Claude to trust it, so in the Claude API its text belongs only in a `tool_result` block, the block that carries a tool's output. There are two ways to get it there, both when the log is first loaded and whenever it changes.

The first leaves the call to Claude. The app tells Claude to read the log with a tool and includes none of the log's text in that message.

The second has the app write the exchange itself. After the next user message, it appends an `assistant` message containing a `tool_use` block, followed by a `user` message whose `tool_result` block holds the log's text. In both cases the content arrives as tool output.